**Troubleshooting launch plans under the Anthropic Cyber Defender Program Requirements**

These entries concern Constrained Offerings, the constrained products that approved organizations offer through Anthropic's Cyber Verification Program.

**Problem: The plan for a Specialized Access product schedules the penetration test after release.**
The test must come before general availability. A qualified independent third party performs it, or an internal red team independent of the builders, using a scope from Anthropic that includes attempts to obtain unconstrained model access. Fix High and Critical vulnerabilities first, and give Anthropic the executive summary, in-scope findings and evidence of remediation before launch.

**Problem: The Specialized Access team discussed threats but documented nothing.**
A written threat model is mandatory at this tier. It identifies reasonably foreseeable misuse vectors and maps each one to preventive and detective controls.

**Problem: The Specialized Access checklist has six items.**
The summary has seven: data separation, vulnerability management, misuse logging and monitoring, a fallback for suspended model access, the pen test, the threat model, and a formal review for productizing with Specialized Access capability together with any added requirements Anthropic sends in writing. Completing all seven as worded in the table is still not enough, because the full requirements apply.

**Problem: A Red Team Access team assumes formal review belongs only to Specialized Access.**
Red Team Access has its own formal review, covering productizing with Red Team Access capability. Added requirements that Anthropic sends in writing bind that product too.

**Problem: Someone is searching for a version older than 1.0.**
None exists in the version history. Version 1.0 was the initial version, with an effective date of November 16, 2026.